**Questions and Answers on the Catalyst by Zoho Plugin for Claude**

**What kind of product is Catalyst by Zoho?**
Its listing in the Claude marketplace calls it a full-stack development platform. The listing says that the platform is for building web applications, APIs, automation workflows, and AI-powered software.

**Where does a developer use the plugin?**
The listing places it in the developer's coding workflow. It says that the plugin, which it refers to as "the Codex plugin," helps developers use Catalyst services directly from there.

**Does the plugin cover data as well as deployment?**
According to the listing, it covers both. Managing databases and storage is one of the activities that the plugin is said to make easier, and deploying applications is another. Creating backends and automating tasks are named alongside them.

**Is integration limited to Zoho's own services?**
It is not, by the listing's account. The description says that the plugin makes it easier to integrate with Zoho and with external services.

**What does the listing say about moving between tools?**
It claims that the plugin makes the backend, database, storage, deployment, automation, and integration work easier without the developer switching between multiple tools.

**How many tools does the plugin list, and what are they called?**
The Catalyst by Zoho plugin lists four tools. Their names are `ZohoMCP_executeTool`, `ZohoMCP_getFeatures`, `ZohoMCP_getSchema`, and `ZohoMCP_listTools`.